An accounting assistant reconciles a quarter's ledgers through a custom tool that needs about five minutes. For that whole stretch the chat shows nothing, and users assume that the app has frozen.

Async tools on the Claude API address this silence. The application answers the slow tool call right away with a running result, which is a `tool_result` block with `"status": "running"`. Once the reconciliation finishes, it sends the real output as a late result: another `tool_result` block with the same `tool_use_id`, in a later `user` message. The request also has to declare the wait tool, which lets Claude wait for that output.

Async tools are intended for custom tools that take minutes, and they need a model that supports them. Some other API features have limits with async tools or aren't available with them, so the developer should check each feature that the assistant uses.